**How do I register a plugin marketplace in Claude Code settings instead of running the add command? It's on our own git server.**

Write it under `extraKnownMarketplaces`. That setting is a map: each key is a marketplace name, and each value is an object containing `source`. This entry registers a marketplace from a git repository at its `main` branch:

```json
{
  "extraKnownMarketplaces": {
    "your-marketplace": {
      "source": {
        "source": "git",
        "url": "https://git.example.com/your-org/your-marketplace.git",
        "ref": "main"
      }
    }
  }
}
```

The word `source` appears twice on purpose. The outer one holds the marketplace source object, and the inner one names its type, here `git`. The `url` is the repository to clone, and omitting `ref` would select the repository's default branch.